**`end_turn` after a successful `str_replace`**

`end_turn` is the `stop_reason` on the last response of an example in which `claude-opus-5-6` fixes `primes.py` with the Claude API text editor tool. It follows the application's report that the `str_replace` edit succeeded. The response holds one `text` block explaining the fix, and no `tool_use` block appears in it. With the text shortened, it has this shape:

```json
{
  "model": "claude-opus-5-6",
  "stop_reason": "end_turn",
  "role": "assistant",
  "content": [
    {"type": "text", "text": "I've fixed the syntax error in your primes.py file."}
  ]
}
```